Delete External Key, a beta organization endpoint of the Claude API, is called directly at `api.anthropic.com`. The curl request uses the `DELETE` method, puts the External Key's ID in the path, and sends the API key as a bearer token in the `Authorization` header. The call is rejected while any workspace references the config.

```bash
curl https://api.anthropic.com/v1/organizations/external_keys/$EXTERNAL_KEY_ID \
    -X DELETE \
    -H 'anthropic-version: 2026-10-21' \
    -H "Authorization: Bearer $ANTHROPIC_API_KEY"
```